**Organization** is the option to select from the dropdown menu at the top of the Data retention page in the Claude Console when no **Encryption keys** section is visible. That section is the one for customer-managed encryption keys (CMEK). Choosing **Organization** is the first thing to try. It may not be enough, because the section also depends on the user's role and on CMEK being turned on for the organization.